An automation tinkerer creates a scratch folder, launches a Claude Code background session in it, and has a cleanup step that deletes the folder a moment later. The session never begins:

```text
Couldn't start a background session (working directory no longer exists or is not accessible: /tmp/demo)
```

Her cleanup won the race. This error means the directory the background session was started in disappeared while the session was still starting up. Claude Code declines to start the session, and the message names the missing path so she knows which folder vanished.

She has two ways forward. She can recreate the directory shown in the message, here `/tmp/demo`, or dispatch from a directory that does exist. Either way, she then tries again.